**Q: My drift alert fired on `code_execution_network_egress_enabled`. It flipped to `false` in the Compliance API's effective settings, and nobody touched network egress. Someone did disable code execution. Related?**

Directly related. The effective organization settings endpoint reports enforced values, and `code_execution_network_egress_enabled` is `false` whenever code execution is off. Disabling code execution is enough to change that row, with no edit to the egress setting itself.

Expect the same kind of dependency on `sso_provisioning_mode`. A configured SCIM (System for Cross-domain Identity Management) mode shows in that row only while directory sync is enabled. With directory sync disabled, the row does not report the SCIM mode that was configured. Have your alert check these underlying features before it flags either row.